**I thought connecting Okta to the Claude API only meant registering our issuer URL with Anthropic. Is there more to create?**

The issuer is one of three resources. Workload Identity Federation with Okta needs a federation issuer (your Okta custom authorization server URL), a service account, and a federation rule that matches Okta's token claims and targets that service account.

In the Claude Console, open the Workload identity page at `platform.claude.com/keys/workload-identity`, click **Connect workload**, and select **Custom OIDC**. The wizard walks through all three and creates them for you. Sending the same values to the Admin API is the other route.

Before starting, confirm that you have permission to create service accounts, federation issuers and federation rules in the Claude Console for your Anthropic organization.